To save time, an engineer at an insurance quoting startup wrote a script that asks the registry which build is available, checks its signature and deploys it to the link between Claude and the rating engine. For a Claude Enterprise MCP tunnel this shortcut has a hole: older signed releases also pass the signature check, so a pass doesn't prove that the build is the intended release.

The chart version and the three digests must come from the MCP tunnel releases page, not from the registry. There is one digest each for the Helm chart, the `tunnel-gateway` image and the `tunnel-client` image, and each starts with `sha256:`. The same values fill the placeholders in later upgrade commands. If the signing identity changes, the releases page also supplies the new value for cosign's `--certificate-identity-regexp`.